The beta header `server-side-fallback-2026-07-01` enables server-side fallback, the Claude Platform feature that retries a refused request on another model inside the same API call. The feature has beta status on two platforms: the Claude API and Claude Models on Google Cloud (Anthropic managed). In the Python SDK, the header value is passed in the `betas` argument of `client.beta.messages.create`:

```python
betas=["server-side-fallback-2026-07-01"],
```